**Timeline: Claude Code's move to auto mode on Pro, Max, and Team**

Anthropic's Claude changelog entry titled "Auto mode is becoming the default mode in Claude Code" describes two dated changes for users on the Pro, Max, and Team plans. The billing change came one week before the change to the default.

**August 7: the classifier overhead stops being charged.** Auto mode in Claude Code has a classifier, and that classifier uses a small number of extra tokens on each tool call. Those extra tokens are the classifier's overhead. Anthropic stated that, as of August 7, it no longer charges Claude Code users on Pro, Max, and Team plans for them.

**August 14: new sessions start in auto mode.** From this date, a new Claude Code session on a Pro, Max, or Team plan runs in auto mode, which makes it the default mode for those three plans. The changelog illustrates this with a session launched by the `claude` command, its mode line already reading "auto mode on".

**Users with an existing default.** Anthropic separated two cases for the August 14 change. Someone who has pinned a default mode sees no change. Someone who chose a different default themselves may be shown a one-time prompt asking whether they would like to switch.